At a research institute, a principal investigator is planning one project that he expects to fall outside what his team's general life science access to Claude would cover. He asks whether extra access exists for a single project, how long it lasts, and whether he can count on using Claude Mythos for it.

Anthropic's Life Sciences Verification Program, in beta since September 17, 2026, has a grant called High-risk Use. It is an add-on, separate from the Standard Use grant that covers most life science work for a whole team and renews yearly. High-risk Use applies to a single project and renews every six months.

The model question has a limit attached: High-risk grants for Claude Mythos are limited to a small set of organizations. He can plan around a six-month renewal cycle but cannot assume that his institute will receive a High-risk grant for Claude Mythos.